**A gradual loss versus a one-time cut**

Whether an organization can survive losing a grant may depend on timing. Funding that disappears all at once gives one picture, while half gone in year one and the remainder in year two gives another. To see the second picture, ask Claude in the same chat to take the grant-loss scenario from its budget comparison and redraw it with a second year as a taper, then ask whether the read has changed.